**Refresh tokens after a premature workspace archive**

A refresh token in Linked billing (beta) gets new access tokens without asking the customer, but it shouldn't be used once the app's earlier default workspace has been archived too soon. Stop refreshing that workspace's customers at once. Until a new default workspace is chosen, their refreshes get `invalid_grant`. After one is chosen, a refresh ends the customer's connection. The remedy is to set the new default workspace and then link again each customer who had a refresh token.